**Q: My script adds users to RBAC groups via the Claude API, and I want to branch on why a call failed. Where in the error response should I look?**

Add RBAC Group Member (`POST /v1/organizations/rbac_groups/{rbac_group_id}/members`) can fail in two ways. It can return the general HTTP errors that any Claude API method may return, and it can return errors specific to this endpoint. For the specific ones, the code is the value of `error.details.error_code` in the response body. An example is `sandbox_egress_restricted`, which arrives with HTTP status 403. Read that field for endpoint-specific handling, and keep a fallback for the general HTTP errors. The endpoint is part of the RBAC Groups API, offered to Claude Enterprise organizations only.